Workload Identity Federation and CLI sign-in are the two replacements for a legacy workspace key on Claude Platform that do not involve creating another Developer API key. Federation serves a workload that has an identity provider, and it needs no long-lived key. CLI sign-in serves code that you run on your own computer. The third option, for all other code, is a personal or service account key.